# Worked example: tracing model changes across three Claude Code launches

Priya uses Claude Code in a terminal on the Anthropic API. Her user settings contain:

```json
{
    "model": "haiku"
}
```

**Launch 1: resuming.** She has an older session saved on Haiku 4.5, and the `haiku` alias now resolves to Haiku 5.5. She runs `claude --resume`, and the session comes back on Haiku 5.5. Resumed sessions usually keep their saved model, but a `model` setting of `haiku` is an exception for sessions saved on a Haiku or Sonnet model: they follow the model priority order. A setting of `opusplan` works the same way for sessions saved on an Opus or Sonnet model. To resume on her own choice, Priya could pass `--model` or set `ANTHROPIC_MODEL`:

```bash
claude --resume --model sonnet
```

**Launch 2: a pick that doesn't stick.** She opens the `/model` picker, presses `s` on an Opus row, and finds her next new session on Haiku 5.5 again. She goes through the possible causes. No project setting, managed setting, organization default, or `ANTHROPIC_MODEL` value is taking priority. The session is new rather than resumed, no save failed, and no newer model replaced her pick. The cause is the `s` key, which, like `--model`, covers one session only. `Enter` would have saved a default.

**Launch 3: pinning a version.** Priya wants one Opus version to stay in place even when a newer model arrives, so she saves the full ID:

```text
/model claude-opus-5-5
```

Typing a name this way saves it as her default, and her next new terminal session starts on that version.